**I have to explain Claude's computer use to my team in one slide. What are the stages from prompt to finished task?**

There are four, using `computer_toolset_20260801` on the Messages API with a supported model such as `claude-opus-5-6`:

1. Your application sends the toolset and a user prompt.
2. Claude judges whether acting on the desktop would help. If it would, Claude replies with calls to member tools, the individual actions such as `screenshot` or `left_click`.
3. Your application runs those calls in order and returns the results.
4. Claude reads the results and either requests more actions, which leads back to step 3, or finishes with a text response.

Steps 3 and 4 repeat with no input from the user, and that repetition is called the agent loop.